**Five wrong beliefs about Claude Managed Agents, corrected**

Claude Managed Agents is a beta service from Anthropic: a pre-built, configurable agent harness that runs in managed infrastructure. Each belief below leads to a design mistake.

**"It replaces the Messages API."** The two serve different use cases. The Messages API gives direct prompting access to the model and is the right choice for a custom agent loop with fine-grained control. Managed Agents is best for long-running tasks and asynchronous work.

**"Nothing is kept once an exchange ends."** Sessions are stateful. The filesystem and the conversation history carry over from one interaction to the next, and transcripts persist until you delete them. Managed Agents is not eligible for Zero Data Retention (ZDR). The exception is self-hosted Managed Agents under Legacy ZDR.

**"A self-hosted sandbox and self-hosted Managed Agents are the same thing."** A self-hosted sandbox is an environment option, which means that it settles where sessions execute. Self-hosted Claude Managed Agents places the whole service on your own infrastructure. The ZDR exception names the second of these.

**"I have to build prompt caching and compaction on top of it."** The harness already includes prompt caching, compaction and other performance optimizations, which are there to make agent outputs efficient and high in quality.

**"It behaves identically wherever I call it."** Managed Agents is in beta on the Claude API, Amazon Bedrock, Claude Platform on AWS and Claude Models on Google Cloud (Anthropic managed). On the last three, some features and session behavior differ from the Claude API, so check the differences for your platform before carrying a design across.